**Exercise with solution: updating a stored user from a refreshed ID token**

*Setting.* An app uses signing in with Claude (in beta, so parameters and behavior can change). It refreshes with scopes that include `openid` and `email`, so each refresh returns an ID token, the signed JWT that identifies the person. The token has already been validated and its claims decoded into a Python dict.

*Task.* Write a function that confirms the person's identity and decides whether the email address counts as verified. At each sign-in, the app saved `sub`, the address, and whether `email_verified` was present.

*Solution.*

```python
def apply_refresh(saved: dict, claims: dict) -> dict:
    if claims["sub"] != saved["sub"]:
        raise ValueError("ID token belongs to another account")

    address = claims["email"]
    if address == saved["signin_email"]:
        verified = saved["signin_had_email_verified"]
    else:
        verified = False
    return {"email": address, "verified": verified}
```

*Why it works.* A refresh never changes `sub`, which makes it the value to match on. The comparison is exact because `sub` is opaque and case-sensitive.

The function reads `email` from the new token, since that claim holds the account's current address. It never reads `email_verified` there. Refreshed ID tokens leave that claim out, and its absence tells the app nothing about verification. An unchanged address keeps the status it had at sign-in, and a changed one is unverified.

*Common wrong answers.* Using `claims.get("email_verified", False)` would mark every address unverified after the first refresh. Comparing `nonce` would reject every refreshed token, because `nonce` is also missing and must not be checked. The same token has no `auth_time` or `amr` either, so code that needs the last authentication time or method can't get it from a refresh. If the refresh's scopes don't include `openid`, don't expect an ID token at all.